**Reviewing an upgrade PR: one `output_format` line changed, its neighbour didn't**

A colleague moved us from `anthropic` 0.x to 1.x (Python) and edited only the first of these calls. It looks inconsistent to me. Should I request changes?

```python
client.messages.stream(..., output_format={"type": "json_schema", "schema": schema})
client.messages.stream(..., output_format=Invoice)  # Invoice is a Pydantic model
```

**Answer:** Your colleague picked the right line. In this upgrade, the value handed to `output_format` determines the edit. The first call passes a dict literal, so it has to move into `output_config`:

```python
client.messages.stream(..., output_config={"format": {"type": "json_schema", "schema": schema}})
```

The second call passes a class name, which is the one form of `output_format` that the `stream()` helper still takes in 1.x, so it stays exactly as written. Apply that test throughout the PR: a dict gets migrated and a class name is left alone.